**Response time matters for my app. How does Claude Fable 5.2 rank for speed against the other current Claude models?**

Anthropic publishes a comparative latency rating, which ranks models relative to the current lineup. Claude Fable 5.2 is rated Moderate, the same as Claude Opus 5.6. Claude Sonnet 5.6 is rated Fast, and Claude Haiku 5.5 is rated Fastest.

These labels are relative rankings and don't give a time in seconds. What your app sees in practice depends on three things: how long the prompt is, how long the output is, and the thinking effort, which the effort parameter sets. Two requests to Claude Fable 5.2 can therefore take different amounts of time even though the model carries one rating.